`client.Beta.Sessions.Create` starts a Managed Agents (beta) session in the Anthropic C# SDK. `Agent` takes the ID of an existing agent, and `EnvironmentID` takes the ID of an existing environment. Setting `AsyncTools` to a `BetaManagedAgentsSessionAsyncToolsEnabledParams` enables async tools for the session.

```csharp
using Anthropic.Models.Beta.Sessions;

var session = await client.Beta.Sessions.Create(new()
{
    Agent = agent.ID,
    EnvironmentID = environment.ID,
    AsyncTools = new BetaManagedAgentsSessionAsyncToolsEnabledParams(),
});
```